D3D11 FLIP is the top rendering backend of the Zoom Meeting SDK for Windows, in the hierarchy D3D11 FLIP > D3D11 > D3D9 > GDI. It uses the swap effect `DXGI_SWAP_EFFECT_FLIP_SEQUENTIAL`, which requires a dedicated child HWND (window handle). The Zoom plugin's Custom UI architecture page treats that requirement as further confirmation that the SDK renders into child windows of the app's window.